Before her consultancy restricts Claude to office and VPN networks, operations manager Dana has to tell staff what will stop working from hotel Wi-Fi. Several consultants assume only chatting is affected and that a link to a colleague's work will still open anywhere.

On a Claude Enterprise plan, the only plan with IP allowlisting, the restriction is broader. Once the allowlist of approved IP addresses is on, chats and projects are available only from allowlisted addresses. The same holds for artifacts, including Claude Docs and other artifact types, and for artifact links shared within the organization. Dana's notice should therefore tell consultants to connect from an allowlisted network before opening any of these. One exception belongs in the notice as well: artifacts shared outside the organization aren't limited by the allowlist.